Supports that differ by group, differentiation that differs by phase and look-fors that differ by tier are gathered into a single grid when the `k12-lesson-plan-creation` skill from anthropics/k12-teacher-skills makes Word documents from `lesson.json`. That grid is one `table` block whose columns are the variants and whose rows are phases or features, each cell kept to roughly 25 words at most. Text that would exceed 3 sentences in a `paragraph` or `labeled` block must be broken up, turned into bullets or put in a table. Titles for sections use `h2` or `h3` blocks instead of bolded paragraphs.